# `client.beta.tunnels.certificates`: `create` and `list` (Anthropic Python SDK)

`client.beta.tunnels.certificates.create(tunnel_id, **params)` creates a certificate under a tunnel. It calls POST /v1/tunnels/{tunnel_id}/certificates and returns a `BetaTunnelCertificate`. `client.beta.tunnels.certificates.list(tunnel_id, **params)` calls GET on the same path and returns a `SyncPageCursor[BetaTunnelCertificate]`. Both are beta methods in the Anthropic Python SDK, and both take the tunnel's ID as the first argument, followed by request parameters as keyword arguments.

```python
# client is the SDK client
certificate = client.beta.tunnels.certificates.create(tunnel_id, **params)
page = client.beta.tunnels.certificates.list(tunnel_id, **params)
```